**Supplier invoice looks higher than what we signed for. Which Orla Finance Ai Recipes skill catches that, and what does it compare?**

The one you want is orla-recipe-bill-vs-contract, a skill in the Orla Finance Ai Recipes plugin on the Claude marketplace. It checks supplier bills against what was agreed in the contract, and it is meant for use before the bills are paid. Among its checks, it compares the unit prices on the bill with the contract prices, taking in any price review clause that the contract contains. It looks at extra charges. It also checks the arithmetic of the bill's lines and of the tax.